**Personal connectors in a Claude Tag channel**

Claude Tag can use a user's personal connectors, the ones set up in that user's own account, while working in a Slack channel. Two conditions apply: the work must be for that user's own tasks, and the user has to allow it first. Anything Claude does this way runs with the user's permissions and is recorded under their name. The personal connectors still aren't part of the channel's configuration.